A language-learning app generates practice dialogues, and its lead developer has saved the tutor persona as one stored definition running on `claude-opus-5-6`. She sees the word "beta" attached to it and wonders whether moving to an earlier model such as `claude-sonnet-4-6` would remove the label.

It would not. What she saved is an agent configuration in Claude Managed Agents: a reusable, versioned bundle of model, system prompt, tools, MCP servers and skills. Agent configurations are in beta on every model, so her model choice leaves the status unchanged. The required beta header, `managed-agents-2026-04-01`, is also the same either way.

In the Python SDK the calls sit under `client.beta.agents`. This one prints the history of her tutor, held in `agent`:

```python
for version in client.beta.agents.versions.list(agent.id):
    print(f"Version {version.version}: {version.updated_at.isoformat()}")
```